**Syllabus excerpt: reading list for a unit on the Claude API**

This unit draws its reading from the "Additional resources" page of Claude Platform. That page has two headings. "Learning resources" lists the Quickstarts, the Courses, the Claude Cookbook, the use case guides and the Glossary. "Resources for AI ingestion" lists the API primer for Claude ingestion and llms.txt, which are formats meant for a model to take in. Assigned reading comes from the first heading.

**Week 1: vocabulary.** Keep https://platform.claude.com/docs/en/about-claude/glossary open during class. The Glossary is the place to check key terms and concepts about Claude and about language models.

**Week 2: guided lessons.** Follow the Courses at https://academy.claude.com/courses, which give step-by-step instruction on building with Claude.

**Week 3: a complete application.** Choose one project from https://github.com/anthropics/claude-quickstarts and read it through. Each Quickstart is an application that was built with the Claude API and can be deployed.

**Week 4: production thinking.** Pick one of the use case guides from https://platform.claude.com/docs/en/about-claude/use-case-guides/overview. Write one paragraph on how it differs from your Week 2 reading. As a starting point, the Courses proceed lesson by lesson, while a use case guide goes in depth on building a common use case for production.

**A note on links.** The readings for Weeks 2 and 3 are not hosted on platform.claude.com. The Courses are on academy.claude.com and the Quickstarts are on GitHub, so bookmark both addresses separately.